**Q: How many findings does synthesize-research aim for, and what's in each one?**

The synthesize-research skill in Anthropic's product-management plugin aims for 5 to 8 key findings, ordered by priority, which it defines as frequency x impact. Each finding has five elements. The finding statement is one clear sentence describing the insight. Evidence consists of supporting quotes, data points or observations with source attribution. Frequency is how many participants or sources support the finding. Impact is how significantly it affects the user experience or the business. The confidence level is High (strong evidence), Medium (suggestive) or Low (early signal).